A repository address plus an auth token is what it takes to add code hosted on GitLab, BitBucket or another non-GitHub Git provider for security scanning. Code on a GitHub Enterprise Server instance follows a different path: the instance needs an existing connection to Claude Code in the cloud, and the Claude GitHub App must be installed on it. Meeting the applicable set of conditions makes those repositories available to Claude Security, which is in beta for Claude Enterprise accounts.